On Google Cloud Storage, Enterprise Frontier Safeguards (beta) files sit one level deeper than on Amazon S3. When the Case bucket was set up using the Claude Console's Terraform file, your Anthropic organization ID is the first folder of each path. Safety Cases, Anthropic's requests to investigate messages, are thus under `<organization ID>/review-cases/`, and Safety Notice files are under `<organization ID>/review-notices/`. To hear about new arrivals, run a scheduled listing of both locations and raise an alert per new object, using the JSON API's `Objects: list` method.